**Q: I'm new to Claude Cowork. I have a Workday export, our headcount plan and the payroll register scattered around my computer. How do I get Claude to work on them, and where does the result end up?**

Set a working folder. Drag the three files into one folder, then give Claude access to that folder in the Claude desktop app. Claude reads its inputs from there and writes the finished headcount reconciliation back to the same place. A March folder named `FY26-Close / Headcount / March` might hold:

```
workday-roster-2026-03-31.xlsx
FY26-headcount-plan-v4.xlsx
payroll-register-mar.xlsx
cost-center-map.csv
```

The fourth file is a reference map of cost centers, kept alongside the roster, plan and register that Claude compares.